# Code review: seeding test conversations for a Claude Agent SDK session browser

The change under review runs a few throwaway conversations with the Python Claude Agent SDK so that a session list has data to display.

```python
from claude_agent_sdk import ClaudeAgentOptions

opts = ClaudeAgentOptions(model=MODEL, cwd=MY_REAL_PROJECT)
```

**Comment 1: use a dedicated directory.** `cwd` decides which project a conversation belongs to. Transcripts go to `~/.claude/projects/<encoded-cwd>/<session-id>.jsonl`, so all runs with one `cwd` collect in one bucket, the one `list_sessions(directory=...)` later reads. Pointing the seed runs at a real project mixes them with your actual Claude Code sessions. A separate demo directory isolates them.

**Comment 2: limit the work per run.** These conversations exist only to produce transcripts. Turning tools off with `allowed_tools=[]` and setting `max_turns=1` holds token usage to a minimum.

**Comment 3: make the run self-contained.** Add `setting_sources=[]` so that neither user nor project settings are loaded.

**Comment 4: choose the model on purpose.** The Claude Cookbook session browser tutorial (published March 30, 2026) used `claude-haiku-5-5` since short demo sessions should be cheap and fast. That reasoning fits this seeding script. It is not a recommendation for the production agent, which should run on whichever model suits it.

The suggested revision matches the tutorial's minimal, text-only configuration:

```python
import os
from pathlib import Path
from claude_agent_sdk import ClaudeAgentOptions

MODEL = "claude-haiku-5-5"
DEMO_DIR = str(Path("session_browser_demo").resolve())
os.makedirs(DEMO_DIR, exist_ok=True)

opts = ClaudeAgentOptions(
    model=MODEL,
    cwd=DEMO_DIR,
    max_turns=1,
    allowed_tools=[],       # text-only, no tool loop
    setting_sources=[],     # skip user and project settings
    permission_mode="default",
)
```